Leave the stack untouched and reach your Anthropic account team immediately: that's the instruction for one kind of setup after Anthropic's access to a customer-owned Amazon S3 bucket disappears in the Enterprise Frontier Safeguards (EFS) beta. Redeploying with an update, tearing it down, or standing up another stack alongside it for that bucket are all ruled out. It applies when the bucket's IAM roles came from CloudFormation.